**Q: Does setting `speed: "fast"` on a Claude request change whether zero data retention applies?**

It doesn't. Fast mode, which gives higher output tokens per second on supported Claude models, is eligible for zero data retention (ZDR). A fast request goes to the same Messages API endpoint as a standard one and simply gets faster inference, so ZDR holds whichever speed setting the request uses.

There is one condition to keep in mind: restrictions apply to Covered Models. Eligibility for fast mode as a feature therefore doesn't remove model-level limits. If the model you call is a Covered Model, check those restrictions as well.